**Two timelines for one message to a Claude Managed Agents session (Java SDK)**

A session in Claude Managed Agents is started from an existing agent and reports its activity as events over an SSE (server-sent events) stream. That stream carries only what occurs after it has been opened. The two sequences below use identical calls from the Java SDK's beta namespace and differ only in order.

**Send first**

1. The program sends "Review the auth module" to the session.
2. An event occurs in the session while no stream is open.
3. The program opens the stream.
4. The event from step 2 is never delivered on this stream.

**Stream first**

1. The program opens the stream.
2. The program sends "Review the auth module".
3. Events that follow the message occur while the stream is open, so the stream delivers them.

The second sequence is the one to write:

```java
try (var stream = client.beta().sessions().events().streamStreaming(session.id())) {
    client.beta().sessions().events().send(session.id(), EventSendParams.builder()
        .addEvent(BetaManagedAgentsUserMessageEventParams.builder()
            .addTextContent("Review the auth module")
            .build())
        .build());

    // Iterating the stream directly needs Java SDK 3.3.0+
    for (var event : stream) {
        // handle each event
    }
}
```

The message is assembled from the inside out. `BetaManagedAgentsUserMessageEventParams` receives the instruction via `.addTextContent(...)`, the `EventSendParams` builder wraps it via `.addEvent(...)`, and `send` transmits the result.

Note the first argument of `send`: it is `session.id()`, the same ID that opened the stream. A user message has a session as its recipient, so `agent.id()` has no place in this call.